Kenji's refactoring bot depended on the built-in instructions that Claude Code gives the model, although he never wrote a line to ask for them. He is now moving the bot from a 0.0.x release of the Python SDK to a newer one and wants it to keep those instructions.

He has to ask for them explicitly. Version 0.1.0 of the Claude Agent SDK for Python stopped including the Claude Code system prompt by default, a breaking change that gave developers full control over agent behavior. A system prompt is the standing set of instructions that an agent works under. To use the Claude Code one, Kenji sets the preset on his options:

```python
from claude_agent_sdk import query, ClaudeAgentOptions

options = ClaudeAgentOptions(
    system_prompt={"type": "preset", "preset": "claude_code"}
)
```

Without that setting, 0.1.0 left the Claude Code prompt out.